**Q: I'm staring at voyage-4, voyage-4-large and voyage-4-lite and honestly can't tell what separates them. Which one do I pick for multilingual search?**

All three are text embedding models from Voyage AI's latest generation, and they sit at different points between quality and cost.

- `voyage-4-large` delivers the best general-purpose and multilingual retrieval quality. Choose it when search quality is the priority.
- `voyage-4` is optimized for general-purpose and multilingual retrieval too, and it balances quality with efficiency.
- `voyage-4-lite` is optimized for latency and cost.

For multilingual search, `voyage-4-large` is the choice for top quality and `voyage-4` is the balanced one. You select the model by name in the `voyageai` Python package:

```python
import voyageai

vo = voyageai.Client()
result = vo.embed(["Sample text 1"], model="voyage-4-large", input_type="document")
```